# Resource templates in the Model Context Protocol

A Model Context Protocol (MCP) resource is a piece of context data, such as a file, that a server identifies by URI. Version 2026-07-28 of the MCP specification also defines resource templates, with which a server exposes parameterized resources. Each template is a URI template as defined in RFC 6570. The template `file:///{path}`, for instance, stands for the files in a project directory. Template arguments may be auto-completed through MCP's completion API.

Clients discover templates with `resources/templates/list`, an operation that supports pagination and caching. The `cursor` parameter is optional. This request leaves out the `_meta` fields for brevity, although every real request must include the required ones:

```json
{
  "jsonrpc": "2.0",
  "id": 3,
  "method": "resources/templates/list",
  "params": { "cursor": "optional-cursor-value" }
}
```

An example reply:

```json
{
  "jsonrpc": "2.0",
  "id": 3,
  "result": {
    "resultType": "complete",
    "resourceTemplates": [
      {
        "uriTemplate": "file:///{path}",
        "name": "Project Files",
        "description": "Access files in the project directory",
        "mimeType": "application/octet-stream"
      }
    ],
    "nextCursor": "next-page-cursor",
    "ttlMs": 300000,
    "cacheScope": "public"
  }
}
```

Here `resultType` is `"complete"`, the templates arrive in the `resourceTemplates` array, and `nextCursor` points to the following page. The caching fields are `ttlMs` and `cacheScope`; `300000` and `"public"` are example values.

Every entry in the array is a template definition. It includes `uriTemplate`, from which resource URIs are constructed, and `name`. Five more fields are optional: `title` (a human-readable name for display), `description`, `icons`, `mimeType` and `annotations`. One of them carries a condition: a template states a `mimeType` only if all resources matching the template share that type.